One boolean named `use_aws` controls how a freight-quote tool picks its model string. A contractor added it to route quote requests through Claude Haiku 5.5 on Amazon's cloud, assuming a single Amazon route and a single ID.

A true-or-false flag is too coarse, because Claude Haiku 5.5 has three distinct options there. Amazon Bedrock is one platform. Amazon Bedrock (bedrock-runtime) is listed separately from it. Claude Platform on AWS is a third, apart from both. Each pairs with a particular model ID:

- Amazon Bedrock: `anthropic.claude-haiku-5-5`
- Amazon Bedrock (bedrock-runtime): `global.anthropic.claude-haiku-5-5`
- Claude Platform on AWS: `claude-haiku-5-5`

The third ID matches the one used on the Claude API, while the two Bedrock IDs differ from it and from each other. The contractor should replace the flag with a setting that names the exact platform and look up the ID from that name.